Each chat in the assistant-ui × Claude Managed Agents quickstart is its own Managed Agents session. To let the spreadsheet analyst carry per-dataset conventions from one chat to another, the quickstart's CLAUDE.md suggests passing an extra resource at session create:

```
resources: [{ type: "memory_store", ... }]
```

This option, offered once the base app works, is the memory store extension.